The maintainers of an online-course grading tool have checked every field in their identity token, and all of them agree with the Claude Platform configuration. Logins still fail. They suspect Anthropic can't get the public keys needed to check the signature.

In Workload Identity Federation those keys form the issuer's JWKS, and the test depends on the issuer's `jwks.type`:

- For `discovery`, fetch `<jwks.discovery_base or issuer_url>/.well-known/openid-configuration` over public HTTPS on port 443, then confirm that the `jwks_uri` in it resolves.
- For `explicit_url`, fetch the configured JWKS URL directly.
- For `inline`, confirm that the issuer's signing key hasn't rotated since you registered the keys.

Timing can also explain a brief failure. If the issuer rotated its signing key and began signing with it immediately, exchanges can fail for up to a minute while Anthropic's JWKS cache refreshes.